`terraform init` followed by `terraform apply` deploys the Amazon S3 setup for a Claude Enterprise Frontier Safeguards (EFS) bucket. In bash or zsh:

```bash
terraform init
AWS_REGION=us-east-1 terraform apply -var "bucket_name=<bucket name>" \
  -var "organization_id=<organization id>" -var "region=us-east-1"
```

Once the apply completes, the remaining step is pressing "Test setup" in the Claude Console. The region shown, us-east-1, is Anthropic's recommendation. When the command that the Console gives you names a different region, that region wins: a bucket created anywhere other than the region entered in the Console does not pass "Test setup".